# Comparing the Three Skills Behind the Zoom SaaS OAuth Guide

The partner-built Zoom plugin in Anthropic's knowledge-work-plugins repository organizes its material into skills. Its guide "Building a SaaS App with Zoom OAuth Integration" draws on three of them.

| Skill | Coverage | Listed as required |
|---|---|---|
| `oauth` (primary) | User OAuth, token management, PKCE | Yes |
| `zoom-rest-api` | Meeting and user API endpoints | Yes |
| `webhooks` | Deauthorization notifications | No |

The two supporting skills differ in direction. With `zoom-rest-api` the app calls Zoom. To create a meeting for a user, it POSTs to `https://api.zoom.us/v2/users/me/meetings` with `topic`, `start_time`, `duration` and `type: 2`, which denotes a scheduled meeting. The user's access token goes in an `Authorization: Bearer` header.

With `webhooks` the app listens instead. When a user revokes access, the endpoint matches the `app_deauthorized` event, takes the user ID from the payload, and deletes that user's stored tokens. The guide chains to the `webhooks` skill for webhook setup.

```javascript
app.post('/webhooks/zoom', (req, res) => {
  if (req.body.event === 'app_deauthorized') {
    const userId = req.body.payload.user_id;
    await deleteUserZoomTokens(userId);
  }
});
```

The guide's six-item testing checklist touches all three skills. Four items concern authorization and tokens: the user authorization flow works, tokens are stored encrypted in the database, tokens auto-refresh before expiration, and refresh token expiration is handled. One item checks that meetings are created successfully via the API, and one checks that the deauthorization webhook is handled.